A market-research assistant sometimes ends its work partway through, with no finished answer. The developer's hand-written Python loop treats any response lacking a local tool call as complete, and the logs for these cases show `stop_reason` equal to `"pause_turn"`.

On the Claude API, that value means a server-side tool hit its iteration limit. The turn is paused and can be continued. A manual tool loop appends the assistant's content to the history and sends the request again. It adds no tool result, because a paused turn has none.

```python
# inside the while loop, after response = stream.get_final_message()
if response.stop_reason == "pause_turn":
    messages.append({"role": "assistant", "content": response.content})
    continue
```

Order matters here: the check belongs before the test that exits when no `tool_use` blocks are present. Developers using the Python SDK's tool runner get this resumption automatically from `anthropic` 1.1.0.